To improve its prompts, a developer at a commercial printing firm wrote a script that downloads objects from the company bucket and tries to parse out what estimators asked the internal quoting helper. The script finds nothing usable.

Nothing is broken. The workspace runs Enterprise Frontier Safeguards (EFS), a beta offering on Claude Platform, and the bucket was selected under **Sealed Safety Data storage**. Anthropic sends Sealed Safety Data there: prompts, responses, and model reasoning, encrypted in Anthropic's format. Your team can't read it, even in a bucket that you own.

An EFS workspace has a second storage setting for readable material. **Safety Case and Transcript storage** determines where Anthropic sends Transcripts and Safety Cases for your team to read. It is optional, and the developer's admin can select the bucket there now or later. Transcripts exist only for requests sent while the Compliance API is on.